**Why the MCP tunnel Compose file has no `ports` entries**

Leave `ports` out of `docker-compose.yaml` when deploying an MCP tunnel for Claude Enterprise. Also restrict who may run processes on the Linux host, and don't attach unrelated containers to the Docker network that Compose sets up. These precautions share one cause: whatever process connects to the stack's proxy can reach the MCP servers behind it, since no caller authentication happens in `mcp-proxy`.